**`expected` under three grading methods**

The contents of `expected`, the field stored with an input in an eval case for a Claude-powered app, vary with how the output is graded:

| Grading method | What `expected` holds |
|---|---|
| Programmatic check (code tests the output, such as an exact match) | The literal target |
| Pairwise comparison (a judge model picks the better of two outputs) | The baseline response to compare against |
| Pointwise rubric (a judge model scores one output against criteria) | Possibly the per-case rubric text that the judge reads |

The rubric row is one option rather than a requirement.